**Auto mode and infrastructure destroy commands (Claude Code 2.1.183)**

Auto mode, the Claude Code mode in which a classifier reviews what the agent is about to do, started blocking three infrastructure teardown commands in version 2.1.183:

```bash
terraform destroy
pulumi destroy
cdk destroy
```

The block has one exception: a command is let past this check when the user asked for the specific stack. The change shipped as part of an auto mode safety improvement that also covered destructive git commands.